`axt-verify` needs no change for the ML-DSA-65 signature that checkpoints of the Access Transparency transparency log (beta) gain on February 5, 2027. Checkpoints are the log's signed commitments to its entries, and from that date they carry the new signature beside the ECDSA one. The tool checks the signatures from whichever keys its release has built in. Replacement of the ECDSA key is a different event, and it does require upgrading `axt-verify` on the switch date.